The `computer_toolset_20260801` entry for Claude's computer use tool rejects five parameters from earlier tool versions, and a request containing any of them returns an `invalid_request_error`. `name` is rejected because the toolset version fixes the member names. `display_width_px`, `display_height_px` and `display_number` are rejected because coordinates are always in the pixel space of the screenshots you return. `enable_zoom` is rejected because zoom is a member tool, controlled through the `configs` parameter.